Ravi maintains equipment at a bottling plant and has a 60-page service manual that he wants marked up for the night shift. His question is how much of it Claude reads before suggesting anything.

In the PDF Viewer plugin from Anthropic's anthropics/knowledge-work-plugins repository, the `/pdf-viewer:annotate` command answers this in its second step, Understand. After the PDF is open, Claude is told to call the `interact` tool with `get_text` on the first page range, which is at most 20 pages. The purpose is to read the content ahead of the Propose step, in which Claude describes the annotations it plans to make. For Ravi's manual, that first read covers no more than 20 of the 60 pages. The workflow then proceeds section by section, with Ravi reviewing each batch of annotations before Claude continues.